**We run a small research shop and I'm curious: why did Audience Strategies pick Claude over other AI models?**

Audience Strategies, which produces the annual "State of Electronic Music" report, evaluated multiple AI models, and Anthropic's case study gives three factors behind its choice of Claude. One was the extensive context window, which let the team process entire interview transcripts; founder David Boyle said, "We can input vastly more information—more interview transcripts, strategy documents, and research pieces." Another was Claude Projects, which are shareable and hold knowledge files live-linked to the latest version of Google Docs, so the distributed team could collaborate. The third was writing style: to the team, the output felt human rather than artificially structured.